The `tools` array of a Claude API request is where other tools are added alongside the computer use tool. The bash tool and the text editor tool are included in the same array as the `computer_toolset_20260801` entry. Custom tool definitions that you write yourself are added the same way, as further entries next to the computer use toolset.